**I'm writing design notes for a PHP service that uses Claude's Files API, and I want to describe what expiry means for the stored data. What should I read before I commit to wording?**

Read the File expiration section at `https://platform.claude.com/docs/en/build-with-claude/files.md`. Do that before your service relies on expiry for data handling, because Files API expiry is not a guaranteed-deletion control, and a sentence such as "the file is erased when it expires" would promise too much.

What you can safely write now is the functional behavior. In the Anthropic PHP SDK, `expiresInSeconds` on `$client->files->upload()` sets when a file expires, counted from the upload. The value can't be changed later, and a message that references an expired file fails.